Every Monday, Dmitri, a plant geneticist, retypes a paragraph about his project into a fresh Claude chat, then spends an hour scanning journals by hand. When a new model is announced, he guesses whether it is any better. Claude Academy's AI Fluency for Scientists, a beta course, has learners build three things that replace these routines. The first is a workspace in which Claude already knows his research, so the repeated explanation stops. The second is an agent that finds new papers in his field and reports to him each week. The third is a benchmark made of five tasks, which shows whether a newly released model performs better at his own work.